**Failed versus never attempted: two different messages**

Within one turn of computer use on the Claude API (`computer_toolset_20260801`), an action that broke and an action that was skipped afterward both return `is_error` as true, but their `content` differs. The broken one describes its own problem. Every skipped one carries the same sentence, which in Python looks like this:

```python
result["content"] = "Not executed: an earlier computer action in this turn failed."
result["is_error"] = True
```

In this snippet, `result` is the `tool_result` dictionary for the skipped call. That fixed sentence is the halt text.